Three checkboxes appear in the mock-up for a drone-photography agency's security screen, one for each reason why an exception might have lapsed. The developer goes looking for an array of reasons to tick them from and finds a single string.

The Claude Compliance API's Security posture results give each shown attestation (a sign-off on a control) one `state`. When several reasons apply, the response reports the first match in this order:

1. `check_passing`: the check passes, so there is no risk to accept.
2. `setting_changed`: the check fails on a value other than the one whose risk was accepted, or the accepted risk was already recorded as ended.
3. `review_due`: the end date has come.

An accepted risk that is past its end date and whose check now fails on a different value therefore reports `setting_changed`. A single label suits the data better than checkboxes, as a higher reason hides the lower ones.